**ToolUse and ToolResult blocks in Claude tool use**

A ToolUse block is the part of Claude's response that requests a tool, meaning a function that the application has made available. A ToolResult block is what carries the function's output back to Claude. Between the two sits the developer's own server, which calls the function. In a multi-turn conversation with Claude on Google Cloud's Vertex AI, this exchange can repeat: a ToolUse block for `get_current_datetime` is answered by a ToolResult block, and a later ToolUse block for `add_duration_to_datetime` is answered by another.